Before any number in a financial model is touched, the reason for the update is sorted into one of five types. New quarterly actuals count as an earnings release, and a company's updated forward outlook is a guidance change. An analyst altering assumptions on new data is an estimate revision. Moves in interest rates, FX or commodity prices are a macro update, while M&A, restructuring, a new product or a management change is event-driven. This sorting is Step 1, Identify What Changed, of the model-update skill in Anthropic's anthropics/financial-services repository on GitHub.